**Three things to add to each request if a key might be in the environment?**

*A colleague mentioned a guard for processes using a Linked billing customer token, but couldn't recall the names.*

Where `ANTHROPIC_API_KEY` might be set beside the customer's OAuth access token, every Claude API request should carry:

- the `anthropic-user-profile-id` header
- `billing_policy` with `bill_to: "user_profile"`
- the `user-profiles-billing-2026-10-01` beta header

The guard exists because some clients, such as the `ant` CLI, send the key in place of the token. It doesn't stop that from happening. It narrows the result: a guarded request that goes out with the key either fails or bills the customer named in the header. Linked billing belongs to Claude Platform OAuth, which is in beta, so parameters can change.